# Code review: a Python pipeline over Claude Code events

The submitted Python code processes Claude Code OpenTelemetry events, loaded as dictionaries of attributes.

```python
ordered = sorted(session_events, key=lambda e: int(e["event.sequence"]))
prompts = [e for e in ordered if e["event.name"] == "user_prompt"]
```

**Comment 1: the sort key is wrong.** `event.sequence` belongs to the Claude Code process, not the session. It begins at 0 whenever a process starts and climbs until that process ends. It even continues through `/clear`, which gives the conversation a new `session.id`. Resuming without forking does the opposite: the `session.id` stays, while the numbers come from the new process and can fall or repeat. Sort by timestamp and use the counter only to break ties.

**Comment 2: `prompts` is later joined on `prompt.id`, which isn't unique here.** A `user_prompt` event with `delivery.mode` set to `mid_turn` (v2.1.324 or later) has the running turn's `prompt.id`, so the join repeats that turn's rows. Keep only events without `delivery.mode`.

```python
ordered = sorted(
    session_events,
    key=lambda e: (e["event.timestamp"], int(e["event.sequence"])),
)
prompts = [
    e for e in ordered
    if e["event.name"] == "user_prompt" and "delivery.mode" not in e
]
```

**Comment 3: the planned transcript join is fragile.** The usable keys are:

- `message.uuid` on `user_prompt`, `assistant_response` and `api_response_body`
- `request_id` on API events, stored as `requestId` on assistant entries
- `tool_use_id` on `tool_result`, `tool_decision`, `assistant_response` events for messages sent with a tool, and `safety_event` events other than end-of-turn ones

The transcript entry format is internal to Claude Code and changes between versions, so any release can break this join.